Building and debugging an Airwallex integration is one of the uses described on a plugin page in the Claude marketplace. The method it names is to connect Airwallex's documentation to Claude, "allowing Claude to implement integration best practices." The plugin making this claim is the one called Airwallex, listed on claude.com under the tagline "Manage global finances".